Kling 3 Pro lacks the `@Image1` reference grammar, the tag syntax for referring to an image inside a prompt. The QuickDesign skill for the @quickdesign/cli tool draws a practical consequence: descriptive prompts carry more weight with Kling 3 Pro than with Seedance R2V, Seedance 2.0's reference-to-video model. Its advice for writing Kling prompts is "Be more verbal."